# Planning a summarization feature around preserved thinking

A developer who writes their own summary into a long Claude conversation changes content on purpose. On Claude API models with preserved thinking, such as `claude-fable-5-2` and `claude-sonnet-5-6`, each thinking block is bound to what came before it, and a prefix check tests that binding. Altering earlier content after Claude produced a block, or omitting or moving a thinking block located between others, brings a 400 error stating that the block "is bound to a different conversation".

A planned drop after one's own summary is one of the two intended uses of `"drop_block"`. The other is keeping existing conversations alive while a change is being fixed. The request sends the header `anthropic-beta: thinking-binding-controls-2026-08-01` with:

```json
{
  "thinking": {
    "type": "adaptive",
    "block_binding": {
      "prefix_mismatch_behavior": "drop_block"
    }
  }
}
```

An app that has left `thinking` unset so far can add this object with no other effect, because adaptive thinking is what these models do by default.

Three limits belong in the plan:

- **Cost and quality.** Claude can spend more output tokens rebuilding reasoning it has lost access to, and the prompt cache is invalid beginning at the first dropped block. Quality and latency can shift too. A change on every turn would discard earlier thinking each time and repeat the increase, so run evals on the real workload first.
- **Duration.** The setting shouldn't stay on to conceal a change the code keeps making. Once the invalid blocks are gone from the history, the app can stop sending it.
- **Exceptions.** After removing a secret, personal data or injected text, or when requests turn thinking off, remove the thinking by hand instead.